A New York restaurant group wants an agent to review supply orders every Friday at 8 PM local time. The developer has been converting that hour by hand for a server timer. A manager has also asked whether a stock check could run every ten seconds during dinner service.

Scheduled deployments in Claude Managed Agents (beta header `managed-agents-2026-04-01`) create sessions on a recurring schedule. The `schedule` field takes a cron `expression` and an IANA `timezone`, so the Friday review can be written in local time:

```json
{
  "type": "cron",
  "expression": "0 20 * * 5",
  "timezone": "America/New_York"
}
```

The expression is standard POSIX cron, in the order minute, hour, day-of-month, month, day-of-week. Minute-level granularity is the maximum, which means the ten-second stock check can't be expressed as a deployment schedule.